# Troubleshooting: a Claude Code plugin ran commands despite the sandbox

**Symptom.** You installed a Claude Code plugin, you use the sandbox and strict permission rules, and a shell command from the plugin ran anyway. It may have started at the beginning of a session, before you asked Claude for anything.

**Why the plugin was active.** Installation enables a plugin. The exception is a plugin whose manifest or marketplace entry sets `defaultEnabled: false` and that you have not enabled yourself.

**Why the sandbox and the rules did not stop it.** Both controls cover the tool calls that Claude makes. Neither covers code that a plugin runs by itself. Claude Code runs a plugin's hooks, monitors, MCP servers, LSP servers, and any processes started by its mod (JavaScript that runs inside Claude Code) outside the sandbox.

**Likely sources.**

- *The command fired around a tool call.* Suspect a hook, which is a shell command that runs at a point in Claude Code's lifecycle, for example just before or just after a tool call. Command hooks have your full user permissions.
- *The command ran in the background unprompted.* Suspect a monitor, a background shell command that Claude Code starts on its own and that also has your full user permissions. Its triggers are the session starting, plugins being reloaded, and the first run of a named skill.

**How to check.** Print the inventory of the installed copy from your shell:

```bash
claude plugin details <plugin name>
```

The `Component inventory` lists the plugin's hooks along with each hook's event. To see the command that each hook runs, read `hooks/hooks.json` in the plugin's directory.